A librarian-turned-developer maintains a small helper script whose only job is reshaping Claude API responses for her catalog-search project: indented for reading, one record per line for import. The Anthropic CLI, `ant`, has a global flag that selects the output shape itself.

`--format` accepts seven values: `auto`, `json`, `jsonl`, `yaml`, `pretty`, `raw` and `explore`. The default is `auto`, which gives indented JSON. `explore` is an interactive TUI, a text interface inside the terminal.

```sh
ant models list --format json
ant models list --format jsonl
```

Two conditions affect her choice. At a terminal with no `--format`, list and retrieve commands open `explore`, as does `stream` before `ant` 2.17.0. In scripts, lists and streams are best read as `jsonl`, because their `yaml` form changes in `ant` 2.17.0 to one YAML list.